**Will migrating fix the error on a mandatory tool call?**

A data-extraction job on the Claude API insists that the model call a tool, and it fails with an error whenever a `budget_tokens` thinking budget is enabled. That failure is the defined behavior of extended thinking. Switching `thinking.type` to `"adaptive"` may or may not help, because under adaptive thinking the outcome varies by model. The developer needs to confirm, for the specific model being called, how adaptive thinking treats this feature, which is named forced tool use.